**Q: I always launch `claude remote-control --spawn same-dir`, so nothing I do during that run gets remembered for the project, right?**

Not quite. Claude Code saves a project's Remote Control spawn mode from two kinds of choice, both made in your own terminal:

- Your answer when `claude remote-control` asked `Spawn mode for this project:`, where `1` means `same-dir` and `2` means `worktree`.
- The mode you switched to by pressing `w` while the server was running.

The second one counts even on a run you started with `--spawn same-dir` or `--spawn worktree`. So if you launched with `--spawn same-dir` and then pressed `w`, Claude Code kept `worktree`. A server starting in a saved mode prints a `Spawn mode` line containing `saved for this folder`.